**Q: My WebSocket connection to Zoom RTMS times out. I saved the server URL from an earlier webhook and reuse it, which should be fine, so it must be the network, right?**

Not necessarily, and reusing the saved URL is a mistake in itself. The RTMS troubleshooting guide in the partner-built Zoom Plugin for Claude lists three causes of a WebSocket connection timeout: network issues, a firewall blocking WebSocket, and an expired server URL. Your cached URL may be the third.

The guide gives three fixes:

1. Check network connectivity.
2. Ensure the firewall allows WSS, meaning secure WebSocket traffic.
3. Use a fresh webhook payload, and don't cache URLs.